Recording a short training video for teammates, the developer of a used-bookstore cataloging tool wants the Claude Console steps for the shop's Azure key in the right sequence.

On Claude Platform, a customer-managed encryption key (CMEK) from Azure Key Vault is set up like this:

1. Open **Encryption keys** on the Data retention page.
2. Click **Add key**, enter a **Display name**, select **Azure Key Vault**, and click **Continue**.
3. Check the **Organization tag**, enter **Vault URI**, **Key name** and **Tenant ID**, leave **Client ID** empty, and click **Add**.
4. Click **Verify** beside the key and look for **Connected**.
5. Attach the key to a workspace.

Step 5 deserves a pause in the video, since an attached key can't be removed or replaced, and Anthropic can't recover the protected data if the key is deleted. Teammates who prefer scripts can do this add-and-attach part with the Admin API.